**A facilitator's sprint, in sequence**

The stakeholder-update skill in Anthropic's product-management plugin covers four meetings, each with a purpose, a format and facilitation tips: stand-up / daily sync, sprint / iteration planning, retrospective, and stakeholder review / demo. This timeline shows one way to arrange the skill's tips across a sprint.

**Before the work starts: planning.** The facilitator arrives with a proposed priority order and does not ask the team to prioritize from scratch. Overcommitment gets pushback, since committing to less and delivering reliably is better. Every item needs a clear owner and clear acceptance criteria, and items that are underscoped or have hidden complexity are flagged.

**Daily: stand-up.** The limit is 15 minutes, and discussions that emerge go offline. Blockers are the highest-value part, so they are tracked and followed up until resolved. With nothing to sync on, the stand-up is cancelled.

**When there is progress to show: stakeholder review.** A framed question such as "What feedback do you have on X?" is better than "Any thoughts?" Feedback is captured visibly, with a commitment to address it or explain why not. Stakeholders are told what kind of feedback is actionable at this stage.

**Looking back: retrospective.** Attention stays on systems and processes, not individuals. Action items are limited to 1-3, because with more than that nothing changes. Earlier action items are followed up, since people stop engaging when that never happens, and the format varies occasionally to prevent staleness.